**New to this: what's the quickest way to get Perseus Vault onto my machine?**

Perseus Vault, the persistent memory plugin for Claude, installs with a single shell command:

```sh
curl -sSf https://raw.githubusercontent.com/Perseus-Computing-LLC/perseus-vault/main/scripts/install.sh | sh
```

The command uses `curl` to fetch `scripts/install.sh` from the `main` branch of the Perseus-Computing-LLC/perseus-vault repository on GitHub and pipes that script to `sh`, which runs it. Perseus Vault itself is a single Rust binary with an embedded SQLite database, and it does not need Docker, Postgres or a cloud service.